**Q: What kind of API key works for listing project tag keys? I figured any Admin API key would do.**

Being an Admin API key is only part of the requirement. The List Project Tag Keys endpoint, `GET /v1/organizations/apps/project_tag_keys`, accepts an organization-level Admin API key that has the `read:project_tags` scope. Before you call it, check both conditions: the key is at the organization level, and `read:project_tags` is among its scopes. The credential alone doesn't open the endpoint either. The Admin API for project tags is in beta for eligible Claude Enterprise organizations, and every request must also carry the beta header `anthropic-beta: ce-project-tags-2026-10-09`, which the SDKs and the `ant` CLI send for you.